**Five steps in order**

A survey-analysis startup is writing a runbook for a polling firm that will apply to Anthropic itself. The first draft switches the firm's traffic over as soon as the application is sent, and a reviewer asks what the real sequence is.

For a customer who applies directly for Enterprise Frontier Safeguards (EFS) on Claude Platform, the order is:

1. Create a user profile with `access_type` set to `application`, if the firm has none.
2. Send the "Apply from a vendor's link" instructions, and create an enrollment link when the firm is ready, unless it already linked the profile for its internal use.
3. Retrieve the profile on a schedule and check `storage`, `cmek` and `human_review_exemption`.
4. Set up the firm's bucket and key.
5. Add the `anthropic-user-profile-id` header to every request.

The draft moves too early: until step 5, the firm is served as a customer without EFS.